**Where Control Sits in the Go Tool Runner**

The Anthropic Go SDK offers a beta helper for the Claude API called `BetaToolRunner`, found in the `toolrunner` package. It automates the tool use loop, in which Claude requests a tool, the application executes it, and the result travels back to Claude in another request. The application registers each tool with a handler, the Go function that performs the work.

The runner handles each turn as one unit. Whenever Claude calls tools, the runner executes them and appends both the assistant message and the tool results to the conversation. It always does this, so code that loops around the runner has no opportunity to refuse a call.

The `runner.Params` value can look like a way to intervene, but edits to it influence only requests sent later. A tool call that Claude has already made is unaffected by them.

That leaves the handler as the place to make the decision. A developer who wants a person or a policy to approve an action writes an approval gate, a check at the top of the handler that comes before any of the real work. If the gate returns an error, the handler exits early and the work never executes. Claude receives that error as a `tool_result` block marked `is_error: true`.

Consider a `send_email` tool. The runner will invoke its handler every time Claude calls it, and nothing in the outer loop changes that. The handler, however, can test the recipient first and return an error for an unapproved address, in which case no email leaves the system and Claude is told that the call ended in an error.